**Q: I figured my MCP App can call whatever tool it likes and open links whenever it wants, since it's my code. Right?**

Not necessarily, because the host decides which capabilities your app gets. An MCP App is an interactive HTML interface from a Model Context Protocol server that runs in a sandboxed iframe, and every exchange between it and the host passes through the postMessage API. The host application controls what is available over that channel. One host might limit which tools the app is allowed to call, and another might turn off the `sendOpenLink` capability. Your app therefore cannot assume that every tool or capability is available in every client.